While tidying up, Jonas deleted a cloud configuration he thought was unused, and his next task came back with "The project's environment was removed". In Claude Code Projects (public beta), each task runs as a thread, and a cloud thread provisions a cloud environment before Claude begins. Jonas picks a different environment in **Project settings > Environment**. That change applies to new threads.

His next attempt stops with a second message, "Setup script failed". A setup script is how a cloud environment installs tools. Jonas corrects the script in the environment, then asks Claude in the project conversation to run the task in a new thread. Using a new thread is what makes the script run again.